A release reviewer is handed a prototype that works well in demos. It is an Electron desktop app that embeds Zoom meetings, takes raw data from the meeting, and passes messages between the app's processes. The team wants to ship it to customers unchanged, and she has to decide whether to sign off.

The `zoom-meeting-sdk-electron` skill, part of the partner-built Zoom plugin in Anthropic's knowledge-work-plugins repository, gives her a reason to pause. Its core notes state: "Raw data and IPC patterns require explicit security hardening in production." IPC means inter-process communication, the message passing that the prototype relies on.

The warning names both areas that this Zoom Meeting SDK app uses, and it applies to production. She asks the team to plan explicit hardening of the raw data code and the IPC code before release. The skill's raw data example is `examples/raw-data-pattern.md`.